**Computer use and browser use tools: retention eligibility**

The computer use tool (`computer` toolset or tool) in the Claude Messages API is client-side: screenshots and files are captured and stored in your environment, not by Anthropic. It is eligible for HIPAA readiness and zero data retention (Legacy ZDR and the beta Enterprise Frontier Safeguards ZDR). The browser use tool (`browser` toolset) is also client-side and ZDR eligible, but HIPAA readiness doesn't cover it. Requests that include the browser use tool are not blocked.